**Checking my understanding of the Engineering plugin's doc skill: it prefers pointing to an existing doc over pasting its text in, and real examples over description?**

Both readings are right. The `documentation` skill in Anthropic's Engineering plugin (anthropics/knowledge-work-plugins) has a principle called "Link, don't duplicate", which it explains as referencing other docs instead of copying them. Another principle, "Show, don't tell", means using code examples, commands and screenshots. As an illustration, a README written this way would print the install command itself, and it would link to a separate architecture doc rather than repeat that document's text.